**Q: I go back and forth between claude.ai and Claude Code all day. My understanding is that I need to install each plugin in both places and keep the two copies matching myself. Is that right?**

No, not when both use the same account. Skills and plugins you've enabled on your claude.ai account now sync to Claude Code sessions in the terminal that are signed in with that account. According to Anthropic's changelog, the result is that "you don't have to install them twice or keep two copies in step." Enabling a skill or plugin on claude.ai is enough for it to reach those terminal sessions. One case needs attention: when Claude edits a synced skill in the terminal, that change isn't saved to your account, and Claude Code tells you how to save it.